**How do I get a self-hosted agent to put all its finished files in one folder?**

State the folder's full path in the agent's system prompt, and pick one that the worker's file tools are able to write to. For a self-hosted sandbox in Claude Managed Agents (beta), two placements work:

* **Within the working directory.** If the worker's working directory is `/workspace`, then `/workspace/outputs` is a suitable choice.
* **Outside the working directory.** Only SDK workers support this. Add the directory to `allowed_roots` in Python, `allowedRoots` in TypeScript, or `AllowedRoots` in Go.

If you run the `ant` CLI worker, the second option is unavailable, so keep the collection folder inside the directory you set with `--workdir`.